Used to sending JSON everywhere, a junior developer at a retailer plans to encode her zipped plugin folder as text and place it in a JSON body for a pre-release check.

Validate Plugin Marketplace Archive, the Plugins API endpoint she needs, takes a file upload instead. The request is `multipart/form-data`, and the `.zip` goes in a form field named `archive`:

```bash
curl https://api.anthropic.com/v1/organizations/plugin_marketplaces/validate_archive \
    -H 'Content-Type: multipart/form-data' \
    -H 'anthropic-version: 2026-10-21' \
    -H "Authorization: Bearer $ANTHROPIC_API_KEY" \
    -F 'archive=@/path/to/archive'
```

The part needs a filename. A missing filename, a second archive part or any other form field produces a 400. The zip must be DEFLATE- or STORE-compressed and at most 32 MB; a larger one produces a 413. The endpoint needs an Admin API key with `read:plugins` or `write:plugins`, and is for Claude Enterprise organizations only, excluding those with HIPAA readiness enabled.